A call-center copilot begins its system prompt with the current time and the caller's place in the queue. Prompt caching is on, yet every Claude API request is billed as if the conversation were new.

The Claude prompt cache needs a byte-exact match from the start of the request. A timestamp or queue position placed ahead of the stable prefix differs each time, so every request becomes a full cache write.

Anthropic tested this pattern. With a status line of just 25 tokens at the front of the system prompt, each request wrote the entire conversation to the cache. After the same line moved to the end of the newest user turn, the cache read stayed intact. The copilot's developer should take the time and queue position out of the system prompt and append them to the latest user turn, after the last cache breakpoint.